The August 2024 Claude Cookbook guide "Summarization with Claude" locates the benefit of a methodical summarization approach in Claude's speed and efficiency, as demonstrated in the guide itself, whose recorded evaluation run compared Claude 3.5 Sonnet with Claude 3 Haiku. With Claude handling the work of condensing documents, the guide argues, people can spend their time on the real decision making. The methodical approach in question is the guide's cycle of prompting, evaluating and iteratively improving.